A bureau director owns his bureau's Claude group and assumes that this also puts him in charge of agency-wide matters such as connecting the login system. He is surprised that those controls are out of reach.

Claude for Government keeps the two kinds of authority apart. Being a tenant administrator is separate from the role that a person holds inside an organization. The tenant is the agency's overall deployment, managed by a short list of tenant administrators, while an organization is a group of users with its own owners and members. As an organization owner, the director can reach the Organization admin and Account views of the portal. The Tenant view is for tenant administrators, and so is connecting single sign-on. To do that work himself, he would have to be a tenant administrator as well.